**Do tool parameters stream token by token from the Claude API?**

*I assumed they'd trickle in like ordinary text. What I see with a long string parameter is silence, then a burst of events. Is a proxy of mine batching them?*

That pattern matches the default behavior of the Claude API itself. It buffers each key and value in a tool's `input` until that key and value are complete. Then it emits them as multiple `content_block_delta` events, each carrying a chunk of partial JSON in an `input_json_delta`. While the model is still generating a value, there might be a delay between streaming events, which is the silence you noticed.

So a gap during a tool call doesn't by itself mean the stream has stalled. Tool use also supports fine-grained streaming for parameter values, which you enable on individual tools with `eager_input_streaming`.